**Terse one:** Java, third-party HTTP client, no Anthropic SDK. Can Claude API spans still attach to my trace?

**Answer:** They can. Code that reaches the Claude API over raw HTTP, or through any client other than the Anthropic SDK, makes the link itself by writing the active span's trace context into the request headers. Trace context is the information that ties a request to the span it was made from. OpenTelemetry's W3C trace context propagator does the writing:

```java
W3CTraceContextPropagator.getInstance().inject(Context.current(), requestBuilder, HttpRequest.Builder::header)
```

The first argument, `Context.current()`, carries the active span, so run this line while your span is current. The second is the request being built, and `HttpRequest.Builder::header` is the method that sets each header on it.